`"titles"`, a beta value of the thinking display setting, makes the `thinking_delta` events of a Claude Messages API stream carry short thinking titles. Each title says what Claude is working on, and a single delta holds at most one. The setting has a second beta value, `"updates"`, which limits the thinking text to the progress updates that some models write between tool calls.